The `error_code` field in a Claude API tool search error says why the search failed. `invalid_tool_input` means the search input was invalid, such as a malformed regex or a pattern beyond the 200-character limit. `unavailable` means the search couldn't run, for example after a timeout or when the service was unavailable. `too_many_requests` means the rate limit for tool search operations was exceeded. A fourth defined value, `execution_time_exceeded`, is not returned by tool search, which reports timeouts as `unavailable`.